**Q: New to this. If Claude Code writes a script in Code Mode, does it stop and ask me before each step?**

That depends on your permission mode. Code Mode is an experimental Claude Code feature, off by default, in which Claude writes JavaScript that makes tool calls. The permission mode decides two things about that code: how it is checked, and whether you can talk to Claude while it runs.

In auto mode and `bypassPermissions` mode, a piece of code can run from start to finish without a single permission prompt. Those modes aren't always silent, though. Some calls still prompt you, such as the actions that no mode auto-approves. In the modes that ask for permission, you answer prompts as the code's calls come up.